A principal investigator runs a structural biology lab where results travel as screenshots in email, drafts circulate as attachments, and each student rebuilds the same analysis steps. He wants one place where the group can pass work around and reuse it.

Claude Science in Claude covers these needs. Lab members can share an analysis, write up results together, and build on the same projects, skills, and plugins. A skill here is a saved pipeline that others can run, and a plugin bundles several skills with the connectors they use.

On Team and Enterprise plans, an Owner controls which kinds of sharing are on. If the investigator's lab is on one of those plans and a kind of sharing is unavailable, the organization's Owner is the person to ask.